**Which blocks get stripped before a tokenless continue? I've got MCP calls and `connector_text` in the turn.**

Two kinds, when you prepare an unfinished turn for a new `user` message under the Resumable Messages beta on the Claude API (header `resumption-2026-10-08`) and have no usable resumption token:

- A `server_tool_use` or `mcp_tool_use` block goes if it has no result and isn't a skipped call. Those removal conditions must both hold, so a call with a result, or a skipped one, isn't covered by this step.
- A `connector_text` block goes if neither a tool call nor a `fallback` block follows it.

Ordinary `tool_use` blocks are handled differently. They each get a `tool_result` at the start of the `user` message, apart from skipped calls.